**Q: Shortest Python for Claude tokens per model per day?**

Use the Usage and Cost Analytics API (beta) through the Python SDK, with your analytics credential's key in `ANTHROPIC_API_KEY`:

```python
client = anthropic.Anthropic()

rows = client.beta.organization.analytics.usage.list(
    starting_at="2026-09-01T00:00:00Z",
    ending_at="2026-09-08T00:00:00Z",
    time_bucket_width="1d",
    group_by=["model"],
    limit=10,
)

for row in rows:
    print(f"{row.starting_at} {row.group.model}: {row.usage.total_tokens}")
```

This covers the first week of September 2026. `time_bucket_width="1d"` splits the range into days, and `group_by=["model"]` splits it by model. You get one row for every model and day that has usage. The rows arrive ranked with the largest `total_tokens` first, so don't expect the printed dates to be chronological. `limit=10` is the page size only.